Spotify's gRPC context propagation project is a tech standardization effort that enforces explicit context propagation for all Java gRPC services throughout the company. It is a complex, breaking change that in many cases would take several hours and deep gRPC knowledge to implement per service. Anthropic's case study on Spotify's Claude Agent SDK background coding agent reports that Claude automated a majority of the implementation, so that engineers only had to review.